When a new matter, deal or case begins, or when a set of files should be kept and worked on together, a user of the GC AI plugin for Claude can collect the documents into a single GC AI project (a matter). The reason for doing so is scope: subsequent reviews and questions are then confined to that project. The component that does this grouping is listed as organize-matter.